**Where non-event notifications travel when MCP Events is in use**

Tool list changes (`notifications/tools/list_changed`), resource updates (`notifications/resources/updated`), progress and logging are unaffected by the MCP Events extension and stay on the core protocol's own mechanisms. A client should not expect them on a push event stream. That stream is logical, defined by the subscription ID on its messages even when stdout is shared under stdio, and it holds nothing but the `notifications/events/*` messages of a single subscription. SEP-3415 (Final, created 2026-10-05) gives `events/stream` this narrow scope rather than making it a general channel from server to client.